`new Anthropic({ apiKey: "your-api-key" })` builds a Claude API client in the TypeScript SDK with an explicitly supplied key. It is meant only for cases in which a specific key has to be injected. In local development the preferred route is the no-argument constructor, which resolves `ANTHROPIC_API_KEY`, `ANTHROPIC_AUTH_TOKEN` or an `ant auth login` profile from the environment, so that no key is hardcoded.

```typescript
import Anthropic from "@anthropic-ai/sdk";

const client = new Anthropic({ apiKey: "your-api-key" });
```